**Q: I'd like a helper in my Claude Managed Agents session to run on a different model with its own skills. Can the main agent set that up when it delegates?**

Not with an inline agent. An inline agent is defined when work is handed out, is never saved, and uses the model, tools, MCP servers and skills of the agent that the session runs.

For a separate configuration, use a predefined agent. Create it first with the model, system prompt, tools, MCP servers and skills it needs, then list it in the `multiagent` block, in `subagents.predefined_agents` for direct delegation or `workflows.predefined_agents` for workflow runs. It runs with its own settings.

These lists belong to the `multiagent_20261001` type, which isn't offered on Amazon Bedrock. Managed Agents is in beta with the header `managed-agents-2026-04-01`.